**Staging and production list different permissions**

A fitness-coaching app lets each gym pay for its own Claude usage. While comparing environments, a new engineer notices that production, registered long ago, carries `org:billing_attribution`, a name she hasn't met on the staging app created last week. She suspects a typo.

The name is real. The product uses Linked billing, a beta feature of Claude Platform OAuth in which customers pay for a product's Claude usage through their own Claude organization. Within it, `org:billing_attribution` is a deprecated scope. An OAuth app registered before the `billing:attribution` scope existed can have it, which explains the older registration.

She shouldn't delete it just to make the two apps match. Once the scope is removed on the **Permissions** tab in the Claude Console, it can't be restored.